"Do we have to reorganize the whole repo first?" asks an engineer at a parking-garage operator. Their Claude-powered tool answers monthly-pass questions, its tests already run under pytest, and sample questions live in a spreadsheet export. A colleague has claimed that measuring answer quality means adopting a dedicated framework and rewriting every sample in a new format.

None of that is required. An eval for a Claude app has three parts: input examples, a way to run the app on each, and a way to grade each output. It should fit the codebase it tests, with no mandated framework, repository restructuring or input schema. The runner is usually a plain Python script, and a CLI or a pytest suite serves too. Here the engineer adds a pytest suite that reads the existing export, calls the tool's real entry point, and grades each answer.